**Why an MCP server may refuse a callback URL with a non-public address**

A webhook URL that resolves into `127.0.0.0/8`, `10.0.0.0/8`, `172.16.0.0/12`, `192.168.0.0/16`, `169.254.0.0/16`, `::1`, `fc00::/7` or `fe80::/10` should normally be turned away by a server implementing the MCP Events extension (SEP-3415, Final, created 2026-10-05). That list is illustrative; the actual test is global routability per the IANA Special-Purpose Address Registries for IPv4 and IPv6. Explicit server configuration can permit such addresses. Validating callback URLs is mandatory, rejecting non-routable ones is a SHOULD, and an extra allowlist of URL patterns is optional. Together these form the extension's SSRF prevention rules.